An IT administrator at a university, Hana, is building a service integration in which her own server calls Zoom's API directly, one server to another. She already has the app's client ID and secret and wonders whether anything else is needed to get a token.

One more key is needed. According to the REST API environment variables reference in the Zoom plugin (`partner-built/zoom-plugin` in Anthropic's knowledge-work-plugins repository), `ZOOM_ACCOUNT_ID` is required in Server-to-Server OAuth mode, abbreviated S2S. It is used for the account token grant, and the reference's note says: "Use `ZOOM_ACCOUNT_ID` for server-to-server service integrations."

Hana finds the value in Zoom Marketplace, among the Server-to-Server OAuth app credentials, and adds it to her `.env` file next to `ZOOM_CLIENT_ID` and `ZOOM_CLIENT_SECRET`, which are required as well.